A graduate student, Lindiwe, has written three pass criteria for her figure-legend skill and suspects they are fuzzy. She wants feedback without losing her own wording. The Claude Academy course AI Fluency for Scientists (beta) calls such criteria an eval and supplies this prompt for Claude:

```
Here is an eval I wrote for my [name of your skill] skill:

[your eval]

How would you improve it? Point out any line that two people could grade differently, and anything important I left out. Suggest changes, but don't rewrite it for me.
```

The prompt targets ambiguous lines and omissions while leaving the editing to her. Claude's suggestions are advice. Lindiwe chooses which ones to take, edits the eval herself, and remains the one who decides what counts as good.